When Claude in Claude Code needs to reach a service that lives outside Claude Code, something has to sit in between and offer Claude a way to use that service. That role belongs to an MCP server, which can supply tools, prompts, and resources that add to Claude's abilities. The protocol that makes this link between Claude Code and such servers possible is the Model Context Protocol, abbreviated MCP.